**Is anything in Claude Teams or Claude Enterprise eligible for zero data retention?**

One thing is: Claude Code on Claude Enterprise. The Claude Teams and Claude Enterprise product interfaces are otherwise not eligible for zero data retention (ZDR).

The Claude Code offering stands apart from legacy zero data retention (Legacy ZDR), the Claude API arrangement in which Anthropic doesn't store prompts or responses at rest after the response is returned, except to comply with law or combat misuse. Two conditions apply. The offering is available only to qualified accounts on Claude Enterprise, and Anthropic must enable it separately. Claude Teams has no such exception. Details are in the [Claude Code ZDR documentation](https://code.claude.com/docs/en/zero-data-retention), which applies to Claude Enterprise organizations only.